**Self-test: five exercises on Claude Managed Agents (beta), with answers**

**1. Can one domain list cover both web tools?**
Each tool should have its own `allowed_domains` allowlist (`allowedDomains` in Java and PHP, `AllowedDomains` in C# and Go). Restrict `web_fetch` to the sites the agent needs. Give `web_search` the sites whose results you want.

**2. An agent reads messages from strangers and has `always_allow` on a tool that runs commands. Is that acceptable?**
It is not. When an agent reads untrusted input, none of its tools that run commands, write files or change records should be on `always_allow`. Review the credentials it holds at that moment too.

**3. Which command checks an agent against Anthropic's security guide, and what does it need?**

```text
/claude-api managed-agents-secure
```

It belongs to the Claude API skill shipped with Claude Code, and it examines the agent, its environments and its vaults. Beforehand, update Claude Code and set up the `ant` CLI for the agent's workspace.

**4. Will that command repair what it finds?**
It only reports. The output pairs each setting to change with a recommended value and lists questions that only you can answer.

**5. Which models can a managed agent use?**
Twenty are supported: `claude-haiku-4-5-20251001`, `claude-haiku-5-5`, `claude-sonnet-4-6`, `claude-sonnet-5`, `claude-sonnet-5-5`, `claude-sonnet-5-6`, `claude-opus-4-5-20251101`, `claude-opus-4-6`, `claude-opus-4-7`, `claude-opus-4-8`, `claude-opus-5`, `claude-opus-5-5`, `claude-opus-5-6`, `claude-mythos-preview`, `claude-mythos-5`, `claude-mythos-5-1`, `claude-mythos-5-2`, `claude-fable-5`, `claude-fable-5-1` and `claude-fable-5-2`.